The chess tournament ended weeks ago, yet Claude still opens its replies in a board-game retailer's events channel with pairing reminders. Someone gave that Slack channel special directions, and the store's developer wants it back on the company's usual ones.

Those directions are the channel's Claude Tag instructions, and the Claude Tag API clears them when the setting is sent as `null`. Omitting the setting wouldn't work, because an omitted setting keeps its value. Using the Python SDK, the channel's `slch_` ID and an Enterprise Admin API key in `ANTHROPIC_API_KEY`:

```python
client = anthropic.Anthropic()

channel = client.beta.organization.claude_tag.slack_channels.update(
    "slch_011CZkZmRt4vNq8sHbYw2KdX",
    settings={"instructions": None},
)

print(channel.settings.instructions)
```

The response has no instructions, and from then on only the inherited ones apply. The API is in beta and available to Claude Enterprise organizations only.